The built-in Microsoft 365 connector arrived in Claude Desktop v1.12603.1, released on 2026-06-11, for third-party (3P) deployments. Administrators configured it from the server presets in the Setup window. Each user signed in through a browser, after which Claude could search and read that user's Microsoft 365 mail, calendar, OneDrive and SharePoint. A later release, v1.14271.0 on 2026-06-18, removed the Beta label from the connector's presets.